**Running many related tasks from one conversation in Claude Code**

When related tasks keep coming and you'd like Claude to coordinate them, Claude Code can keep you in a single continuing conversation while the tasks themselves run elsewhere. Every task gets a thread, which is a separate session that Claude uses for that piece of work. The feature that provides this coordination is Projects, available as a public beta.